Mechanics using a car-repair diagnosis chat complain about the wait. The developer behind it assumes that the smallest Claude model must be the quickest route, picks it, and then raises its effort level until the answers look good enough.

That sequence can miss the best setup on the Claude API. For latency tuning, model, effort and thinking are one search space: a larger model at lower effort can beat a smaller model at higher effort on both axes, and the reverse can happen too. A measured latency search therefore sweeps the three together on the project's eval. Each combination of model, effort level and thinking setting is a configuration, and configurations run over the same tasks, interleaved, with the current setup among them as the baseline. The diagnosis chat's winner is read from those measurements.